"Do I paste the image hashes in by hand?" asks an engineer at an orchestra's ticketing office. He has mirrored the images for the connector between Claude and the seating system, and the Kubernetes cluster needs credentials to pull them.

With the Helm chart for the Claude Enterprise MCP tunnel stack, he usually doesn't. He lists the pull Secret under `imagePullSecrets` and sets only `repository` under `gateway.image` and `tunnel.client.image`. Leaving the rest alone lets the chart's own digests apply to the copies.

```yaml
gateway:
  image:
    repository: registry.example.com/tunnel/proxy
tunnel:
  client:
    image:
      repository: registry.example.com/tunnel/client
```

One case differs. Images that were custom-built for a forward proxy, with that proxy's CA added, also need `digest` set next to `repository`.